**Q: Half my bug reports are "Claude returned a different JSON layout this time." Does Claude Platform have a real fix, or is it all prompt tuning?**

There is a feature built for this, called structured outputs. You describe the layout you want as a JSON schema and include that schema in the request, and Claude's response follows it. The shape is therefore set by the schema you send, and your code knows ahead of time which fields to read.

Structured outputs have stable status on the Claude API and work with supported models such as `claude-opus-5-6`, `claude-sonnet-5-6`, and `claude-haiku-5-5`. In the Anthropic Python SDK, you can write the schema as a Pydantic class and pass it to `client.messages.parse` through the `output_format` argument.